Hoping to save time, a developer at a brewery plans to define once, for the whole Slack workspace, how Claude joins in conversations, and let the taproom, sales and production channels pick it up.

That plan works for most settings of the Claude Tag API (beta, Claude Enterprise organizations only), but not for this one. `reply_mode`, shown in claude.ai as **How Claude participates**, takes a reply mode object and controls how Claude takes part in the channel. It isn't inherited: only the channel's own value applies, and no workspace or organization default flows down to it. A channel that stores none has `null`.

The script has to loop over the channels and write `reply_mode` in each one's `settings` object, through Set Up Slack Channel or Update Slack Channel. Clearing the reply mode with `null` also has its own rules.